Links to the documents on Claude Sonnet 4.5, 4.6, 5 and 5.5 contain `sonnet` followed by the version, for instance `claude-sonnet-4-5` or `claude-sonnet-5-5`. One Sonnet link has the version first, `claude-3-7-sonnet`, and its full form is https://www.anthropic.com/claude-3-7-sonnet-system-card. Behind it are the performance and safety details for Claude Sonnet 3.7, published as the Claude Sonnet 3.7 System Card.